**Does setting `strict: true` on a tool store the conversation?**

It doesn't: neither the prompts nor Claude's outputs are stored. What gets cached is the JSON schema alone, and it stays for up to 24 hours counted from its last use. These terms are identical for strict tool use and for structured outputs on Claude Platform, because both features go through one grammar pipeline. Covered Models are subject to restrictions. The label for this arrangement is qualified zero data retention (ZDR) eligibility.